The Prompt Engineering Interactive Tutorial from Anthropic, found in the anthropics/courses repository on GitHub, is divided into 9 chapters and an appendix. Every chapter pairs a lesson with a set of exercises, while the appendix covers methods that are even more advanced. Anthropic intends learners to work through the chapters in order, and the README directs them to begin at `01_Basic Prompt Structure`.